**Getting the model's next turn in a conversation**

A developer on the Claude platform who has a conversation made of text, images or a mix of the two, and who wants the model to produce the message that comes next, submits that conversation as a structured list of input messages. The beta Messages API reference calls this operation Create a Message, and the request goes to this method and path:

```
POST /v1/messages
```